**Q: The model's finished, but our investment committee wants a written recommendation. Do I have to write that up on my own?**

Claude can do it as a follow-up in the same conversation. It converts the model's numbers and analysis into a narrative investment committee (IC) memo that explains the returns, the risks and why the deal makes sense. Name your firm's template and the sections you want, as in this prompt from Claude Academy:

```
Take the key insights from this model and create an investment memo. Use our standard IC template from Drive. Structure it with these sections: Deal Overview, Investment Thesis, Returns Summary, Key Risks, Recommendation.
```